**Q: We have an older Postgres server, version 12. Will the Claude apps gateway support it, or do we need to upgrade first?**

Version 12 is above the current minimum, provided you are on Claude Code 2.1.290 or a release that keeps its requirement. Claude Code 2.1.290 lowered the Claude apps gateway's minimum supported PostgreSQL version from 14 to 11. Before that release, PostgreSQL 14 was the oldest supported version, so a PostgreSQL 12 server fell short of it. With the change, versions 11, 12 and 13 all meet the minimum, while anything older than 11 remains below it.